**Q: How does the version number get bumped in anthropic-sdk-rust?**

Release automation writes it, and the repository's CLAUDE.md says not to edit it by hand. The details depend on whether `.version-manifest.json` exists.

If it does, PRs add changelog entries, and a maintainer sets the next release's version by adding the file `.changelog/version`. That file holds one line, a version higher than the current one:

```
2.0.0
```

A PR that adds only that file needs no changelog entry.

If the manifest doesn't exist, release automation writes `CHANGELOG.md` and the version files from the commit subjects. A manual edit is then overwritten or conflicts with the release PR.